A backend developer named Priya has watched her colleagues in marketing give the Claude app reusable bundles of instructions. She works in Claude Code all day and also maintains a service that calls Claude through the API, and she wants the same kind of repeatable procedures in both places.

Those bundles are skills, which are folders of instructions, scripts, and resources that Claude loads dynamically for specialized tasks. They are not limited to the chat apps. Skills are available in Claude Code, so Priya can use them in her coding work.

Her service can use them too, with two conditions to note. On the API, skills are in beta, and they are available to all API users who use the code execution tool. Priya's API integration therefore needs to use the code execution tool in order to work with skills.